**I allowed Anthropic to use my chats to improve Claude, and now I'm having second thoughts. Am I stuck with that choice?**

No, the choice isn't permanent. If you use a Claude.ai consumer product such as Claude Free, Pro or Max, you can update your privacy settings at any time to change whether Anthropic may use your data to improve Claude. The control is the "Help Improve Claude" toggle under Settings > Privacy.

Two limits apply when you switch it off. Data stays in training that has already started and in models already trained. Conversations flagged by Anthropic's safety classifiers may also still be used for trust and safety purposes.